Luis coordinates interviews for a logistics firm. On Monday his manager asks for a day-by-day view of who is interviewing this week, for which job, and who will be in the room each time.

The Greenhouse plugin for Claude has a skill named `interview-week` that shows a recruiter's or coordinator's interview calendar from Greenhouse. It covers the next 7 days of interviews, arranged by day and time. Each entry comes with the candidate, the req (the job requisition), the interview and its status. The skill also shows who is on each panel, which answers the manager's last question. Luis should keep the window in mind: the calendar looks 7 days ahead, so an interview scheduled ten days out falls beyond it.